**Finding champions for a Claude rollout**

*How many champions do we need for our Claude rollout, and where do I find them? I was going to ask our biggest AI fans.*

Aim for 1 champion per 25–50 users. Champions are the adopters who drive Claude use among their peers, and there are two good ways to find them. Anthropic provides per-user activity data, which helps admins spot power users early, and function leads can be asked to nominate people.

Don't recruit only fans, though. A pilot made up entirely of enthusiasts gives false positives, so include sceptics as well. Also mix technical and non-technical users, drawn from different departments.